**I created a Bedrock agent with a few memory tool overrides. What will the response show me for each one?**

Create Agent for Managed Agents on Amazon Bedrock (`POST /anthropic/v1/agents`, in beta) returns the agent object, and its `tools` array includes your `memory_toolset_20261030` entry with every default filled in. The entry's `configs` array lists the overrides that you sent, in your order, and it is empty if you sent none.

Each item in `configs` has four fields. `name` is the memory tool identifier, such as `memory_search`, and `type` repeats that same value. `enabled` is a boolean. `permission_policy` is an always-allow, always-ask or auto policy for running the tool. Next to `configs`, the toolset returns `default_config`, which is the resolved default configuration for its tools.